# How to move Claude Code work from the terminal into Claude Desktop

There are several ways to get from the Claude Code CLI to the Code tab of Claude Desktop. Start from wherever you are now.

**Inside a running terminal session.** Type `/desktop`. With a Claude subscription, Claude Code saves the session, opens it in the desktop app, and exits. With a Claude Console account or API key, it first asks what to open, such as a copy of the session or a new session.

**At a shell prompt.** Open Desktop on the current directory without starting a terminal session:

```bash
claude --desktop
```

The flag needs Claude Code v2.1.285 or later and carries the same platform, sign-in, and provider requirements as the `/desktop` command.

**At a shell prompt, with an earlier conversation in mind.** This route needs a Claude subscription.

```bash
# most recent conversation in the current directory
claude --desktop --continue

# another session, using the ID that /status shows
claude --desktop --resume <session-id>
```

The second command prints `Opening session <session-id> in Claude Desktop`, opens the session in the app, and exits. A session name or transcript path is not accepted in place of the ID. A session that is open in another terminal or still running in the background is not moved.

**Already in Desktop.** The `/resume` command works in local sessions only, not in SSH, WSL, or cloud sessions.

1. Close the session in the terminal.
2. Type `/resume` in the Desktop prompt box.
3. Search the sessions started from the CLI on this computer by title, folder, or branch, and preview where each left off.
4. Select the session.